**Q: Surely a chat message is a chat message. The enterprise-search plugin rates them all the same, doesn't it?**

No, the position of the message in a thread matters. On the authority scale of the knowledge-synthesis skill, part of Anthropic's enterprise-search plugin in anthropics/knowledge-work-plugins, chat messages that are thread conclusions rate moderate, described as "informal but real-time". Mid-thread chat messages rate lower because they may not reflect the final position. The same scale, which ranks source types to help set confidence, rates draft documents low because they are not finalized. Task comments have no fixed rank. The skill calls them contextual, and their authority depends on who the commenter is.